A freelance developer named Tomás maintains a language-tutoring chat app for a client. He heard that a speed option he relies on is being retired for the Claude model in his code, and he wonders whether the app will simply get slower or stop working altogether.

It will start failing unless he changes it. Anthropic's changelog entry of October 30, 2026 says that fast mode for Claude Opus 4.8 ends on November 30, 2026. After that, requests to the model `claude-opus-4-8` that include `speed: "fast"` return an error. His app sends this combination:

```
model: "claude-opus-4-8"
speed: "fast"
```

Since the result is an error, any app sending such requests breaks once the removal takes effect. Tomás searches the codebase for requests that pair these two values. To keep fast mode, he changes the model in each one to `claude-opus-5-5`.